**mirrorVideo, spotlightVideo and screenshotVideo (Zoom Video SDK for Web)**

`mirrorVideo(enable)`, `spotlightVideo(userId)` and `screenshotVideo(userId?)` are video methods on `Stream`, the media object of the Zoom Video SDK for Web. The first mirrors video and the second spotlights the given user; both return `ExecutedResult`. The third captures a screenshot of video and returns `Promise<Blob>`, and its `userId` argument can be omitted.

```typescript
stream.mirrorVideo(true);
stream.spotlightVideo(userId);
const blob = await stream.screenshotVideo(userId);
```